# Code Review: Adding Skills to an MCP Server

The pull request adds the Model Context Protocol (MCP) Skills Extension to a server. Comments are checked against the design in SEP-2640 (created 2026-04-23). The author's summary:

```
Methods implemented: skills/list
Methods skipped:     skills/get, resources/directory/read
Catalog:             generated on demand, listing returns a subset
```

The submitted `SKILL.md` for the `refunds` skill:

```markdown
# Refunds

---
name: refunds
---
```

**Blocking: `skills/get` is skipped.** The extension defines three methods. Any server declaring it implements both `skills/list` and `skills/get`. Only `resources/directory/read` is optional, so leaving that one out is acceptable.

**Blocking: the skill file does not conform.** A served skill MUST follow the Agent Skills specification. `SKILL.md` sits at the directory root and MUST begin with YAML frontmatter holding at least `name`, whose value is the skill name, and `description`. This file opens with a heading and has no `description`. Corrected:

```markdown
---
name: refunds
description: Steps for processing a customer refund.
---

# Refunds
```

**Approved: the partial listing.** A server whose catalog is large, generated, or otherwise unenumerable MAY return an empty or partial result from `skills/list`. A generated catalog qualifies.

**Request: drop any custom URI layout carried over from before.** One reason for the proposal was that independent implementations had each invented a `skill://` structure, with diverging semantics for authority, path and sub-resource addressing. Use the shared form, such as `skill://acme/billing/refunds/SKILL.md`.

**Note: protocol versions.** The base Resources primitive is the extension's only dependency. For protocol versions 2026-07-28 and later, `skills/list` results also carry the base protocol's list-caching attributes from SEP-2549, so confirm that the handler includes them.